A stamp-auction tool has one helper function that builds the picture part of a request to Claude Opus 5.6 (`claude-opus-5-6`). It always demands a file type, the file's contents and a link, although sellers supply either a scan or a web address, never both.

The helper should branch, because the two image source types in the Messages API carry different fields. A `base64` source holds the encoded image itself in `data` and names its format in `media_type`:

```python
{"type": "base64", "media_type": "image/jpeg", "data": image_data}
```

Here, `image_data` is the base64 string of the scan. A `url` source only references the picture, and this shape has no `media_type` or `data`:

```python
{"type": "url", "url": "https://platform.claude.com/docs/images/vision-example.jpg"}
```

Whichever object the helper builds becomes the `source` of an `image` block in the `user` message's `content` array.